**Q: I'm a developer reading the k12-teacher-skills repo. How does a social studies lesson plan get turned into structured output?**

In Anthropic's `k12-lesson-plan-creation` skill, the parts of a social studies lesson plan become the `sections` array of `lesson.json`, the file the lesson materials are built from in "Step 5 — Output". The formatting hints in the lesson template map onto block types that the renderer understands. Blockquotes become `callout` blocks, bold labels become `labeled` blocks, and lists become `bullets`. While building those sections, Claude is also told to adjust vocabulary, task complexity and source type to the grade band the teacher chose.